**Windsor.ai for Paid Media only makes new campaigns, right? I assume I'd still have to adjust spending by hand.**

No, it handles spending controls too. According to Windsor.ai's listing in the Claude marketplace, the Windsor.ai for Paid Media plugin can set budgets and bids as well as create campaigns. The listing also says that it can add negative keywords, and it names Google Ads as the platform for that. The plugin's `/search-terms` command uses this ability: it finds Google Ads search terms that spend without converting and pushes them as negative keywords after you confirm.